`wslInheritsWindowsSettings` is a managed-only Claude Code key that makes Claude Code on WSL read the managed settings you deploy on Windows. It takes effect when set in the HKLM registry or in a file under `C:\Program Files\ClaudeCode`. Like other managed-only keys, it has no effect in user or project settings files.